**Since people started signing in through the Enterprise Admin Console, our company announcements disappeared from Claude Code, and so did the added directories. How do I get them back?**

Those two fall into different groups. When a developer is signed in, `companyAnnouncements` in the computer's managed settings stops applying, and so does `autoMemoryEnabled` if its value is `false`. Both of these can be entered in the console, so add them there.

Added directories, `claudeMdExcludes`, and display preferences also stop applying from the computer's managed settings, but the console can't set them. For those three, the developer's own settings decide what happens.